When an owner has two ledgers connected, for example Xero and QuickBooks, Claude needs a single place to take cash, revenue, and accounts receivable (AR) totals from. It asks which ledger is the source of record, names that choice in the report's Appendix, and totals from it alone. Both ledgers are still read, but the one not chosen contributes nothing beyond the data only it holds. These instructions belong to business-pulse, the skill in Anthropic's Small Business plugin that produces the pulse report.